**Picking a model for an agent that calls MCP tools**

An agent meant to use Model Context Protocol (MCP) servers can run on models from five families. The Haiku options are `claude-haiku-4-5-20251001` and `claude-haiku-5-5`. Sonnet offers `claude-sonnet-4-6`, `claude-sonnet-5`, `claude-sonnet-5-5` and `claude-sonnet-5-6`. Opus has the longest list: `claude-opus-4-5-20251101`, `claude-opus-4-6`, `claude-opus-4-7`, `claude-opus-4-8`, `claude-opus-5`, `claude-opus-5-5` and `claude-opus-5-6`. Mythos contributes `claude-mythos-preview`, `claude-mythos-5`, `claude-mythos-5-1` and `claude-mythos-5-2`, and Fable adds `claude-fable-5`, `claude-fable-5-1` and `claude-fable-5-2`. Together these are the supported models of the MCP connector in Claude Managed Agents (beta).